**Owner or mode of `/` or `/etc` in Claude Desktop's settings-file error**

The error details for `/etc/claude-desktop-ssh/settings.json`, shown when Claude Desktop can't start Claude Code on an SSH host, may mention the owner or mode of `/` or `/etc`. Check whether an account other than root owned that folder or could write to it. If one did, treat the host as compromised and stop the repair. Otherwise, fix the owner and mode of that folder alone, without `-R`, and leave every other folder that the details name as it is.